The Prior Authorization Review Skill in Anthropic's Claude for Healthcare plugin is organized as two subskills. Subskill 1, Intake & Assessment, works through a prior authorization request and produces a recommendation. Subskill 2, Decision & Notification, finalizes the authorization decision with human oversight and generates the notification sent to the provider. Both subskills include a human decision point where the payer professional steps in.